To have Claude search email, a user needs the Gmail connector, and to have it search a calendar, the Google Calendar connector. Neither job belongs to the Google Drive connector, even though all three involve Google services. A request such as finding a design brief or a budget spreadsheet is a search for files, and that is the case in which Google Drive is the connector to use.